**Slow or unusable answers from an SSH host**

When `claude auth status --json` fails with an error or outputs something besides its answer, Claude Desktop's resume refuses the Linux or macOS SSH host and logs `run_failed`, `not_json` or `too_much`. A host or launcher that is too slow to respond is logged as `timed_out` or `silence` instead. Each word comes last on the line in the device's `main.log` about whether conversations on the host may be resumed.